**Q: I'm on the Max plan, so I assumed I'd get Code Review and PR Steward in Claude Code. Or could our company's API key unlock them?**

Neither route works. Code Review, PR Steward, and Claude Approvals each have two requirements: you sign in with a claude.ai account, and that account is on a Team or Enterprise plan.

Max is a Claude subscription plan, so it meets the sign-in requirement but not the plan requirement. The same goes for Pro and Ultra.

An Anthropic Console API key fails the first requirement, as does a third-party provider such as Amazon Bedrock or Google Cloud (Google managed). To use these three Claude Code features, you need a claude.ai account on Team or Enterprise.